# What a custom GitHub App's token can do in the Claude Code Action

The Claude Code Action can run with a GitHub App that the user creates instead of the official Claude app. The action's setup guide offers a manual route for this, labeled "Option 2", for people who need custom permissions or would rather configure the app themselves. The app begins with the "New GitHub App" button, found at https://github.com/settings/apps for personal apps and in the organization's settings otherwise.

The permissions chosen for the app determine what its token can do. According to the guide, a token generated from the custom app has the exact permissions configured on that app and nothing more. The minimum is Read & Write access to three repository permissions: Contents, Issues and Pull requests. The app must have all three, and it requires no account permissions.

A workflow obtains the token in one step and uses it in the next:

```yaml
- name: Generate GitHub App token
  id: app-token
  uses: actions/create-github-app-token@v1
  with:
    app-id: ${{ secrets.APP_ID }}
    private-key: ${{ secrets.APP_PRIVATE_KEY }}

- uses: anthropics/claude-code-action@v1
  with:
    anthropic_api_key: ${{ secrets.ANTHROPIC_API_KEY }}
    github_token: ${{ steps.app-token.outputs.token }}
```

Here the `app-token` step generates the token from the app's ID and private key, and the Claude step receives it as `github_token` next to `anthropic_api_key`. The app ID, the private key and the API key all come from repository secrets. The guide applies the use of GitHub secrets to every sensitive value, naming API keys, access tokens and credentials, and it advises short-lived tokens whenever they are possible.